Yusuf is about to try an external encryption key on the test workspace of an aquarium-supplies chatbot, on the theory that Terraform can undo the experiment on Friday.

The Anthropic Terraform provider can't fully undo it. Attaching the key to a workspace is one-way. `terraform destroy` deletes an `anthropic_external_key` configuration only while no workspace uses the key, and an archived workspace still counts as using it. Destroying the test `anthropic_workspace` merely archives that workspace permanently, so the key configuration remains undeletable afterwards.

Before the key is attached anywhere, destroy still deletes the configuration. After that point, Yusuf's exit is to let go of it: he replaces the resource with a Terraform `removed` block containing `lifecycle { destroy = false }`. Terraform then stops managing the key without trying to delete it.